**Avoiding lost access while switching plugin versions**

Uploading to an unpinned plugin, one not yet held on a chosen version, can take it away from members, so uploading is the last resort when a content scan blocks the version you want. Look first for a stored version with the desired content and check its scan. Failing that, if the plugin is unpinned and its served version is not withheld, keep that version and send the new files later as a normal build. Otherwise upload and check, turning to support if the result repeats with no changes left. This order governs the setup stage of a Plugins API release pipeline.